**How to revoke** is a part of a linked cloud account's page in Anthropic's Verification Portal. It explains how to remove the verification access that you granted to Anthropic during linking, such as the `AnthropicVerification` role in AWS or the Reader role on an Azure subscription. You can remove that access at any time.